**Flashcards: organization-level reads on Claude Models on Google Cloud (Anthropic managed)**

Each card concerns Google Cloud IAM and the predefined roles `roles/claude.viewer`, `roles/claude.user` and `roles/claude.admin`.

**Card 1.** *A script sends messages successfully with `roles/claude.user`. What happens when it calls `GET /v1/organizations/analytics/cost`?*
It receives HTTP 403. The route needs `costAnalytics.list`, and Admin is the one predefined role that has it.

**Card 2.** *Which routes does `usageAnalytics.list` unlock?*
It unlocks `GET /v1/organizations/usage_report/messages` and `GET /v1/organizations/analytics/usage`. A caller with only the User role is refused on both.

**Card 3.** *Does Viewer hold every `get` and `list` permission?*
No. It holds those on workspace resources. It lacks `usageAnalytics.list`, `costAnalytics.list`, `externalKeys.get`, `externalKeys.list` and the four compliance reads: `complianceReviewCases.get`, `complianceReviewCases.list`, `complianceReviewNotices.list` and `complianceReviewItems.get`.

**Card 4.** *Name the fifth permission of the Safety Cases API.*
It is `complianceReviewCases.update`. Together with the four compliance reads on card 3, it completes the set, which only Admin includes among the predefined roles.

**Card 5.** *How many workspaces do the compliance permissions cover?*
They cover all of the workspaces in the organization.

**Card 6.** *Where are the prompts and responses of flagged messages read?*
They are read at `GET /v1/compliance/review/items/{id}`, which checks `complianceReviewItems.get`.

**Card 7.** *What has to be true before calls to that items route can be audited?*
Data Access logs must be turned on. Google Cloud records the route there, and those logs are disabled by default.